The agent loop of a Claude Managed Agents session stays on Anthropic's orchestration layer even when the environment uses `config.type: "self_hosted"`. That setting relocates one thing, tool execution, so bash, file operations and code run in your container. Tool inputs and outputs keep passing through Anthropic's control plane, because the model has to see the results. The `web_search` and `web_fetch` tools do not move at all and run on Anthropic's servers.